The `wait` tool, declared for async tools on the Claude Messages API, is what Claude calls when it has nothing else to do or say until a result arrives. When `wait` is the only call in a response and a call is running, the loop holds it: it leaves the call unanswered until a running call finishes or the time limit passes. It then answers the wait call and sends the late results in the same message. With no call running, the loop answers `wait` right away.